A furniture designer has created a folding hinge for a chair that will ship to stores. The company's lawyer is weighing whether a copy by another maker would be easy to spot before recommending any spending.

She consults the detectability screen in `/ip-legal:invention-intake`, a skill in the ip-legal plugin of Anthropic's claude-for-legal repository. The screen asks whether a competitor's infringement could be noticed, since a patent on an undetectable invention can never be enforced. It rates four kinds of invention as high detectability (✓):

- a consumer product, where the invention is visible in the product
- a published API, SDK or protocol, visible in network traffic or integration docs
- a physical mechanism in a distributed product, which is reverse-engineerable
- compiled code with distinctive signatures in a distributed binary

The hinge fits the first and third items. That clears one of the skill's six screens.